**Q: I'm new to browser automation with Claude. How do I write a keyboard shortcut like select-all, and how is that different from pressing a few keys one after another?**

A plus sign joins keys into a chord, and a space puts presses in sequence. Both are handled by the `key` action in the Claude Messages API browser toolset, whose input type is `BrowserKeyInput`. To combine modifiers with a key, write something like "ctrl+a" or "cmd+shift+p". For separate presses in order, separate them with spaces, as in "Backspace Backspace Delete". Common key names are supported, including "Return", "Tab", "Escape" and "BackSpace".

```json
{ "text": "ctrl+a" }
```

```json
{ "text": "Backspace Backspace Delete" }
```